**Mid-conversation system messages for changed instructions or tools**

A mid-conversation system message is the way to change instructions or tools during a Claude Fable 5.1 session without rewriting the `system` or `tools` parameters. Rewriting is harmful because the Claude API's prefix check passes a thinking block only while the system prompt, the tool list and all earlier messages are unchanged. A system prompt altered mid-session fails that check and also invalidates the prompt cache from the changed point onward. Sending the update as a new message leaves the existing prefix as it was.